Storing, renewing and retiring Zoom OAuth tokens comes down to five recommended habits. An app keeps tokens from the S2S OAuth flow in a cache, refreshes access tokens ahead of their expiration, always stores the new refresh token that a refresh returns, encrypts tokens at rest, and deals with revoked tokens gracefully. These five make up the best practices list in the token lifecycle guide of the Zoom plugin's OAuth skill, a partner-built plugin for Claude.